The patch skill is part of Anthropic's `defending-code-reference-harness` repository, which accompanies the guide "Using LLMs to secure source code." Its input is the triage output, the short ranked list of findings left after verification, deduplication and re-ranking. For each finding it generates a candidate diff, and an independent reviewer agent checks every one of those diffs.